Before adopting the AI Governance plugin (ai-governance-legal) from Anthropic's claude-for-legal repository, a managing partner asks a direct question: while it works on one client's engagement, can it look at another client's files?

The answer depends on the `Cross-matter context:` flag in the plugin's practice-level CLAUDE.md, and that flag is `off` by default. The plugin stores each engagement, called a matter, in its own folder under `matters/`. Its matter-workspace skill states that when the flag is off, a skill working in matter A "never reads" files in `matters/B/` for any other matter B. The skill describes this as "the confidentiality guarantee the setting exists to provide." It exists because multi-client practitioners work across many matters, and context from one must not leak into another.